A furniture retailer's assembly-help chat runs on Amazon Bedrock (bedrock-runtime) and calls Claude Opus 5.5 through Converse. When a customer reports a missing screw pack, the code rewrites the top-level `system` field, which invalidates the prompt cache for everything after it.

Mid-conversation system messages solve this. The app appends a `role: "system"` entry to `messages`, the cached prefix stays the same, and the text counts as a system instruction. On bedrock-runtime, the feature is available through the Messages API via InvokeModel only. Converse is not supported, so these calls need to move to InvokeModel.

```json
"messages": [
  {"role": "user", "content": "My screw pack is missing."},
  {"role": "system", "content": "Offer a replacement pack before continuing."}
]
```

This placement is valid because the system entry directly follows a `user` turn and ends the array. A system message with content cannot be the first entry in `messages`.